**Reviewing warm-up code that asks for one token**

During a code review, a call to the Claude Messages API that requests a single token and ignores the answer can look like a mistake. It is a workaround for filling the prompt cache. A clearer version generates no reply at all, bills zero output tokens, and states its purpose in the request itself. That version replaces `max_tokens: 1` with `max_tokens: 0`. The swap holds only where the request allows it, since streaming, extended thinking, structured outputs, forced tool use and Message Batches all reject the zero value.